# Worked Example: Taking a Python Project to an Actor with the Apify Plugin

The Apify plugin in the Claude marketplace supports two activities: running ready-made Actors from Apify, which its listing calls the largest marketplace of tools for AI, and building and publishing your own. Actors are Apify's serverless cloud programs. This example follows the second activity for a developer who already has a working Python scraping project.

**Step 1: Convert the project.** Because the code exists already, the relevant skill is `apify-actorization`, which converts existing projects into Apify Actors. For Python it works through an async context manager. Had the project been written in JavaScript or TypeScript, the route would be the SDK with `Actor.init/exit`. For any language, a CLI wrapper is available.

**Step 2: Generate output schemas.** The `apify-generate-output-schema` skill analyzes the Actor's source code and generates its output schemas: `dataset_schema.json`, `output_schema.json` and `key_value_store_schema.json`. It applies both when schemas are first created and when they are updated, so the developer can return to it later.

**Step 3: Debug and deploy.** Suppose the converted Actor misbehaves on a test run. The `apify-actor-development` skill is the one for developing, debugging and deploying Actors, and it is meant for three situations: creating new Actors, modifying existing ones and troubleshooting them. Here the developer uses it to troubleshoot, change the Actor and then deploy it.

The order of steps is this example's choice. Each skill is matched to the use case that the plugin's listing gives for it.